The Claude Academy course "Claude with Amazon Bedrock" contains 8 quizzes and offers a completion badge. Seven of the quizzes close individual modules: working with the API, prompt evaluations, prompt engineering, tool use, Retrieval Augmented Generation, features of Claude and Model Context Protocol. The eighth is the final assessment quiz, listed after the Agents module.